A consultancy delivers the same warehouse-slotting agent to two clients. One client uses Claude Models on Google Cloud (Google managed), and the other uses Microsoft Foundry (hosted on Anthropic). The lead developer has begun two spreadsheets to track which models can reason about a bin lookup before making the next call.

One spreadsheet is enough. The capability is interleaved thinking, or thinking between tool calls, and both platforms have the same Messages API support list. Seventeen models are Available:

- Claude Fable 5.2, 5.1 and 5
- Claude Mythos 5.2, 5.1 and 5
- Claude Opus 5.6, 5.5, 5, 4.8, 4.7 and 4.6
- Claude Sonnet 5.6, 5.5, 5 and 4.6
- Claude Haiku 5.5

Claude Opus 4.5 and Claude Haiku 4.5 are in beta on both platforms. They interleave only with extended thinking, which is deprecated, and the `interleaved-thinking-2025-05-14` beta header.